An unanswered `ask` in a Claude Managed Agents session's history is a tool call whose permission is `ask` and that has neither a confirmation nor a result. Such a call is still paused. After reconnecting, PHP code looks for these in the listed events and replies `allow` or `deny`, exactly as it would for a call that pauses on the live stream. An unattended run answers `deny`. The example needs PHP SDK 1.0.0 or later, and `approve()` is a function you write.

```php
use Anthropic\Beta\Sessions\Events\ManagedAgentsUserToolConfirmationEventParams;

$client->beta->sessions->events->send(
    $session->id,
    events: [
        ManagedAgentsUserToolConfirmationEventParams::with(
            result: approve($event) ? 'allow' : 'deny',
            toolUseID: $event->id,
        ),
    ],
);
```